**Prompting Claude for JSON: what the Cookbook recipe teaches**

"Prompting Claude for 'JSON mode'" is a Claude Cookbook recipe by Alex Albert, published on March 3, 2024. Its subject is getting reliable JSON out of Claude through prompting alone, without constrained sampling.

The recipe starts from default behavior. Run on `claude-haiku-4-5`, the request "Give me a JSON dict with names of famous athletes & their sports." produced a well-formed dictionary, but a sentence beginning "Here is a JSON dictionary with..." came first. That opening sentence is called a preamble, and because of it the JSON had to be cut out of the reply with code before it could be parsed. The later techniques deal with surrounding text in other ways: removing the preamble, stopping after the JSON, or marking each JSON item with tags.

The choice of model needs explaining. Claude Haiku 4.5 is a legacy model, and the notebook uses it because one technique, assistant-message prefill, is accepted nowhere else. Prefill means ending the request with a partial assistant message for Claude to continue. Current models, Claude Haiku 5.5 among them, answer such a request with a 400 error.

Current Claude models have a different mechanism for strict output. Structured outputs, set through `output_config.format` with a JSON schema, give JSON that is guaranteed to match that schema, and they are the replacement for prefill. The prompting techniques keep a role beside them in two situations: when you want free-form reasoning around the JSON, and when prompts are all you are working with.